**Q: Not on Team or Enterprise. Any way to get Claude to review my code?**

Yes. Open a Claude Code session and run this command on your branch:

```
/code-review
```

It gives you a review on any plan, and it runs in your Claude Code session.

The similarly named Code Review feature is a separate option. It reviews pull requests in GitHub repositories on Anthropic infrastructure, needs a Claude organization on a Team or Enterprise plan, and has to be turned on by an Owner or Claude Ship admin. Without one of those plans, the `/code-review` command is an alternative way to get a review.